**Q: Coming from years of running my own infrastructure, I assumed a freshly installed self-hosted Claude Managed Agents server ships with internet lookup already working. True?**

It doesn't. A self-hosted Claude Managed Agents server has two web tools, and both start switched off. `web_search` lets an agent run web searches, and `web_fetch` lets it read a page. Each one works through the inference provider that your server uses, so the provider is what carries out the search or the fetch. Until an operator turns the tools on in the server's settings, agents on a new installation can neither search nor fetch pages with them.